Of the five models paired with the older of Claude's two beta desktop-control versions, only Claude Haiku 4.5 has not been retired on Anthropic-operated platforms. The other four are Claude Opus 4, Claude Opus 4.1, Claude Sonnet 4 and Claude Sonnet 4.5, whose retirement on partner-operated platforms follows the partners' schedules. That version is `computer_20250124`, a beta form of the computer use tool that is enabled by sending `computer-use-2025-01-24` with each request.